**Seeing how Claude reached an answer on a hard problem**

A developer debugging a complex task often needs more than the final output: which pieces the model split the problem into, which considerations it weighed, and what path led to its conclusion. On Amazon Bedrock, the Claude feature that supplies this is extended thinking. It lets the model spend time reasoning first and write the final response afterwards, and the reasoning itself can be read to understand the result. With Claude Opus 5 or Claude Sonnet 5, the readable reasoning has to be requested, because those models omit it by default.